**The advisor tool's beta header and its tool type**

`advisor-tool-2026-03-01` unlocks the advisor tool on the Messages API and has to accompany requests that use it. The tool, currently in beta, lets a faster executor model ask a higher-intelligence advisor model for a plan or course correction mid-generation. The header value is distinct from the tool type, `advisor_20260301`, which goes in the request's `tools`. The header is written with hyphens and a hyphenated date, while the type uses an underscore and a compact date.